**While correcting our Claude Enterprise MCP tunnel's ID, where does a replacement connect token come from, and should every host get one right now?**

Begin by having an Owner check the correct tunnel's page, opened from **Organization settings > Tunnels** in claude.ai. Where the connect token is already on that page, leave it alone and store nothing. Where it's missing, ask the Owner for a new connect token from that same page.

As for timing, not every host acts at once. An added host, as opposed to the first host, holds off on storing its token until a later step of the correction calls for it. On Helm the new token goes into a new Secret, and on Docker Compose it goes into `data/connect-token` in the deployment directory.